**Only `basic` shows under Client scopes now. Safe to move on?**

*Configuring the Keycloak client that represents our self-hosted Claude Managed Agents deployment.*

Confirm two things first. The **Client scopes** list is paginated, and its second page holds `roles` and `web-origins`. Both have to be removed, so that `basic` is the only one of the initial scopes left. Then open the client's dedicated scope and turn **Full scope allowed** off.

The MCP server's own scopes are a separate matter: you attach those to this client later, as optional. The operator's scope test touches this cleanup too. It adds the scope `roles`, and the result must be `invalid_scope`.